**The `useApp` hook in a React MCP App**

`useApp`, exported by `@modelcontextprotocol/ext-apps/react`, is the React hook that connects an MCP App to Claude Desktop. An MCP App is an app rendered with a Model Context Protocol (MCP) tool call. The hook handles the connection automatically. It accepts `appInfo`, `capabilities` and an `onAppCreated` callback, and that callback is the place to register handlers such as `ontoolresult`.

```javascript
import { useApp } from "@modelcontextprotocol/ext-apps/react";

function MyComponent() {
  const { app } = useApp({
    appInfo: { name: "My App", version: "1.0.0" },
    capabilities: {},
    onAppCreated: (app) => {
      app.ontoolresult = (result) => {
        // Handle tool results
      };
    }
  });
}
```